During a code review at a logistics company, a senior engineer looks at a colleague's Python draft that passes shipping manifests, saved as PDF files, to Claude on Amazon Bedrock. The draft's block for the manifest contains only the file bytes, and she wants a checklist of what else belongs there.

A PDF is sent to Claude on Amazon Bedrock in a `"document"` object, which has three required fields. `"format"` is set to `"pdf"`. `"name"` is the filename without its extension. `"source"` contains the file bytes, read beforehand as binary data. The draft was missing the first two, so the corrected version for `manifest.pdf` reads:

```python
with open("./manifest.pdf", "rb") as f:
    file_bytes = f.read()

manifest_block = {
    "document": {
        "format": "pdf",
        "name": "manifest",
        "source": {"bytes": file_bytes},
    }
}
```